# From Human Memory to the Context Window: Why Position Matters When Prompting Claude

Read a list of words once and then try to recall it. The first few and the last few usually come back, while the ones in between are the first to go. Psychologists have studied this for more than a century under the name **serial position effect**. Early items gain from *primacy*, because they are rehearsed more. Final items gain from *recency*, because they are still fresh. Items in the middle enjoy neither benefit, so a plot of recall against position forms a U-shaped curve.

Large language models show the same curve across their context window, which holds the material that the model is given to work from. In 2023, researchers at Stanford tested this by moving one key fact to different positions inside a long context. Accuracy peaked when the fact stood at the very beginning or the very end. It fell by more than 30% when the fact was buried in the middle.

The cause lies in the architecture. Attention patterns in transformer models naturally give more weight to the edges of the context window than to its center. Missing material in the middle is therefore a structural property of large language models and not an odd quirk.

These findings explain **context degradation**, the phenomenon in which supplying more context makes a model's answers worse. Someone prompting Claude may feel that the safest course is to hand over everything: the complete document, every message in a thread, all the background that can be found. More information does not always lead to a better answer. As with a student cramming for an exam, there is a limit to how much can be held at once, and what sits in the middle tends to disappear first.